Each morning an outdoor-gear retailer's IT lead gets a generated summary: five colleagues asked for something in Claude Enterprise yesterday. She then phones them to learn what they wanted.

The summary is built from `admin_request_created` activities in the Compliance API's Activity Feed. That activity has the requesting member as its actor, but it doesn't name the connector. The Admin API's Connectors API supplies the missing half through two reads:

- `GET /v1/organizations/connector_requests` returns one entry for each connector that current members asked for.
- `GET /v1/organizations/connector_requests/{directory_connector_id}/requesters` returns one entry for each time a current member asked. The path takes the request's `directory_connector.id`.

A Compliance Access Key with `read:compliance_org_data` can call both while the Compliance API is on. Every request needs `anthropic-beta: ce-connectors-2026-09-16`. The API is in beta for Claude Enterprise, and organizations with HIPAA readiness enabled can't use it.